Name, description, and instructions travel together in one object when a Claude Enterprise organization works with a Claude Tag Bundle through the API. What the Bundle grants access to isn't in there. The object is `beta_claude_tag_bundle`, found on `beta/organization/claude_tag/bundles`. It belongs to the Claude Tag API, a beta that is offered to Claude Enterprise organizations only and has the beta header `experimental-claude-tag-2026-10-21`.